In a ski-trip planner, text from the agent's second message gets glued onto its first. The developer resets the live-text buffer on `session.status_running`, assuming that it fires before every message from Claude Managed Agents.

It fires once, at the opening of a turn. Previews from event deltas (beta, header `managed-agents-2026-04-01`) are reconciled for each model request instead. On a turn that completes normally, every model request produces, in order:

1. `span.model_request_start`
2. `event_start`
3. the `event_delta` events
4. the buffered `agent.message`
5. `span.model_request_end`

The planner should start a fresh preview at each `event_start`, keyed by the announced `id`, and replace it when the matching `agent.message` arrives. The previewed events are interleaved with the connection's other buffered events, so the code should dispatch on each event's type as it arrives and not expect the next event to be a delta.